# 401, 403 and 503: three statuses in the MCP tunnel client's log

When the tunnel client of a Claude Enterprise MCP tunnel is turned away, the HTTP status in its log tells the operator where to look: at the credential, at an organizational or network restriction, or at nothing yet.

`HTTP 401 Unauthorized` concerns the credential. The client expects a connect token, so the operator first reads the token's status on the tunnel's page in claude.ai and then replaces the connect token. Sometimes the stored value turns out to be a setup token or some other kind of key. Replacing it in the install doesn't invalidate it. It should be revoked, after a search for other uses, because revocation also disconnects everything else that depends on it. Replacement is likewise the remedy for `invalid credential` when the connect token belongs to a different tunnel. That token is listed on the other tunnel's page and is revoked only if no install there uses it.

`HTTP 403 Forbidden` concerns restrictions, and issuing a new token changes nothing. Each restriction the organization uses needs checking. An egress address absent from the IP allowlist is added by an Owner. A forward proxy between the client and Anthropic has to permit WebSocket upgrades, and any Tenant Restrictions list on it has to contain the tunnel's organization.

`HTTP 503 Service Unavailable`, along with the message `authentication service unavailable`, requires only patience. The second wording mentions authentication, which can tempt an operator to rotate the token, but a new token doesn't help here either. The tunnel client retries on its own, and the operator waits for that retry.